Players of a tabletop wargame ask a rules bot to settle disputes, and each question goes to Claude Haiku 5.5 with the entire rulebook attached. The hobbyist who runs the bot pays for that same text again and again.

Prompt caching addresses repeated content: a cache write stores it, and a cache read reuses it at a lower price. On Claude Haiku 5.5, the rates per million tokens (MTok) depend on prompt length.

| Operation | Prompts up to 100,000 tokens | Prompts over 100,000 tokens |
| :-- | :-- | :-- |
| 5-minute cache write | $0.125 | $0.625 |
| 1-hour cache write | $0.20 | $1 |
| Cache read | $0.01 | $0.05 |

Regular input costs $0.10 / MTok in the lower tier and $0.50 in the upper one, so writes cost more than plain input and reads cost a tenth of it. The minimum cacheable prompt length on Claude Haiku 5.5 is 512 tokens.